Reviewing a developer's sandbox setup, a desktop support technician wants to confirm that the secrets Windows itself keeps for the user stay out of reach.

The profile read grant in Anthropic Sandbox Runtime (srt), Windows support in alpha, lets sandboxed commands read parts of the user profile. Its protected paths are never granted and are explicitly denied to the sandbox group. They include the registry hives `NTUSER.DAT*`, `ntuser.ini`, `ntuser.pol` and `%LOCALAPPDATA%\Microsoft\Windows\UsrClass.dat*`.

Windows' own stores are protected too: `Credentials`, `Protect`, `Vault`, `Crypto` and `SystemCertificates` under both `%APPDATA%\Microsoft` and `%LOCALAPPDATA%\Microsoft`, plus `IdentityCache`, `TokenBroker`, `OneAuth`, `Windows\INetCookies`, `Windows\INetCache` and `Windows\WebCache` under `%LOCALAPPDATA%\Microsoft`. The browser caches under `Microsoft\Windows` are protected rather than merely ungranted because they hold cookie and history databases and pages fetched with the user's sign-ins.